A university's shared gateway forwards hundreds of identical requests to one Model Context Protocol (MCP) server, each asking which study templates it offers. Every student gets the same answer, and Lindiwe, who runs the server, wants the gateway to answer from its own stored copy.

She can allow that with `cacheScope` in her `prompts/list` result. In MCP specification 2026-07-28, this field states the intended scope of a cached response:

```json
"cacheScope": "public"
```

The value `"public"` declares that the response contains no user-specific data. Any client or intermediary, such as a shared gateway or a caching proxy, MAY then cache the response and serve it across authorization contexts, so a copy fetched with one student's access token can answer another student. The value fits Lindiwe's case only because her list has nothing user-specific in it.